**We started with an empty `strictKnownMarketplaces`, then added `anthropics/claude-plugins-official`. I expected the official marketplace to appear for everyone, but some machines still lack it. Why?**

With that entry, Claude Code keeps the official marketplace available where it's already registered, and a fresh machine registers it automatically at its first interactive terminal session. Machines that already ran such a session under a blocking policy, like your empty-array lockdown, are a common miss: Claude Code records the blocked attempt and doesn't retry once the policy changes.

Two other cases are commonly missed: non-interactive environments that run before the machine's first interactive terminal session, and machines where Claude Code has run only through the VS Code extension. Fix them by adding the marketplace to `extraKnownMarketplaces` in the same `managed-settings.json`, or run `claude plugin marketplace add anthropics/claude-plugins-official`.